**When one long page swallows the token budget**

An app that summarizes city council meetings asks Claude to read transcripts published on the web. Most are short, but an all-night session can be enormous, and those requests consume far more tokens than the rest. The developer has been thinking about downloading each page first and trimming it by hand.

That trimming is built into the web fetch tool, which Claude uses to retrieve pages by URL. Its `max_content_tokens` parameter caps how much fetched content enters the context, and the tool truncates whatever goes past the cap. The purpose is to keep token usage under control when documents are large.

```json
{
  "type": "web_fetch_20250910",
  "name": "web_fetch",
  "max_content_tokens": 100000
}
```

This definition goes in `tools` on a Messages API request. Claude Managed Agents accepts `max_content_tokens` too, on the `web_fetch` entry of the agent toolset.